**Claude replied, but the video is still rendering**

An agent starts a render through a custom tool, the application marks the call as running, and Claude answers with text and no further tool call. The turn has finished while the render has not. If the program quits now, Claude never receives the render's output. This response is the one with a `stop_reason` of `end_turn`, and under async tools on the Claude API it must not close the loop. The application keeps looping as long as any async tool call remains running.